**Our EFS key already has grants for US. Does that cover EU as well?**

*We run Claude models on Google Cloud for our customers and want the same Cloud KMS key to serve the `eu` region. I thought IAM was finished.*

It isn't. With Enterprise Frontier Safeguards (EFS, in beta, or Preview on Google Cloud), you grant the EFS key service access once for each region that the key serves. The service account address changes by region: `ar-us`, `ar-eu` or `ar-global`. Each address needs two roles, `roles/cloudkms.cryptoKeyEncrypterDecrypter` and `roles/cloudkms.viewer`. For EU:

```bash
gcloud kms keys add-iam-policy-binding KEY \
  --project=KEY_PROJECT_ID --keyring=KEY_RING --location=LOCATION \
  --member=serviceAccount:cmek-service@pinnacle-antfort-ar-eu.iam.gserviceaccount.com \
  --role=roles/cloudkms.cryptoKeyEncrypterDecrypter

gcloud kms keys add-iam-policy-binding KEY \
  --project=KEY_PROJECT_ID --keyring=KEY_RING --location=LOCATION \
  --member=serviceAccount:cmek-service@pinnacle-antfort-ar-eu.iam.gserviceaccount.com \
  --role=roles/cloudkms.viewer
```

Your US grants went to `cmek-service@pinnacle-antfort-ar-us.iam.gserviceaccount.com`.